A newly hired finance analyst asks an AI assistant how vendor invoices get approved. The reply reads like a general description that could fit any company, and she cannot tell whether her employer follows those steps at all.

The Within plugin is aimed at this gap. According to its Claude marketplace listing, Within lets users "ground answers in how your business actually runs — not generic guesses." The grounding comes from a connection: the plugin's connector, the Within MCP, links to the user's Within workspace, so the organization's own processes can be queried. The analyst would add Within to Claude from the marketplace listing and ask about invoice approval with her company's Within workspace connected. The listing's stated aim is that the answer then rests on her employer's processes.